**Claude Tag notice: "setup is incomplete for this workspace or channel"**

The notice "These settings aren't applied while Claude Tag setup is incomplete for this workspace or channel." appears on a Slack workspace's or channel's page in Claude Tag admin settings. To clear it, select the **Resume** *workspace* **setup** button beside the notice and finish that workspace's setup. On a channel's page, the button's label names the workspace the channel belongs to. Nothing set on the page is lost in the meantime.